Grace cares about just two video session events, the join and errors, so she would like her C++ handler class for a Windows app to define only those. With the Zoom Video SDK that class implements `IZoomVideoSDKDelegate`, the interface that receives callbacks, and the Zoom plugin for Claude describes two ways it goes wrong. Missing pure virtual methods cause a compile error. A wrong method signature means the callback is not called. The minimal example in the plugin's Windows troubleshooting guide fills in the methods it needs and implements all the others as empty:

```cpp
class TestDelegate : public IZoomVideoSDKDelegate {
public:
    void onSessionJoin() override {
        g_joined = true;
    }

    void onError(ZoomVideoSDKErrors err, int detail) override {
        std::cout << "*** onError: " << err << " ***" << std::endl;
    }

    // ... implement all other methods as empty
};
```

If one callback stays silent, Grace should check its signature.